Visitors to a natural-history museum ask questions of a chat guide that carries the whole exhibit catalog in its system prompt. The developer turned on prompt caching and now times replies with `console.time` to guess whether the catalog is being reused. Timing is unnecessary, because the Claude API reports the answer directly. In the TypeScript SDK, every response has three counters on `response.usage`:

```typescript
const response = await client.messages.create({
  model: "claude-opus-5-6",
  max_tokens: 16000,
  cache_control: { type: "ephemeral" },
  system: exhibitCatalog,
  messages: [{ role: "user", content: "Where is the blue whale?" }],
});
console.log(response.usage.cache_creation_input_tokens);
console.log(response.usage.cache_read_input_tokens);
console.log(response.usage.input_tokens);
```

The first counts tokens written to the cache, the second counts tokens served from it, and the third counts uncached tokens. A nonzero `cache_read_input_tokens` confirms a hit. If it stays at zero across repeated requests with an identical prefix, something is silently invalidating the cache.